To keep an expense-splitting bot on track, its developer adds a reminder after every tool output: "Now tell the user the total." Instead of better answers, the bot increasingly returns nothing at all.

On the Claude Messages API, text placed right after a `tool_result` block is a common cause of empty responses with `stop_reason: "end_turn"`. It sets a pattern of user input after every tool use, and Claude follows that pattern by ending its turn. Never add a text block there; the user message should hold the result alone. In Python:

```python
# Incorrect
{"role": "user", "content": [
    {"type": "tool_result", "tool_use_id": "toolu_123", "content": "6912"},
    {"type": "text", "text": "Now tell the user the total."},
]}

# Correct
{"role": "user", "content": [
    {"type": "tool_result", "tool_use_id": "toolu_123", "content": "6912"}
]}
```

Fixing this structure comes first. A continuation prompt in a new user message is a last resort if empty replies persist.